Self-hosted environments for Claude Code, which run sessions on an organization's own infrastructure, leave the starting points for a session unchanged. According to Anthropic's Aug 6, 2026 public beta announcement, users still start sessions from the web, mobile, desktop, or a routine. The difference is where the sessions run: inside the organization's network instead of on Anthropic's infrastructure.